**Q: We're a small team and never wrote down a review framework. What does the product-legal launch review check in that case, and does it treat every market the same?**

When a team has no framework of its own, the launch-review skill in Anthropic's claude-for-legal repository falls back on an 8-category default. The skill describes those categories as "stable framing concepts", and it does not apply one severity everywhere. Within each category, it has Claude research the regulatory regimes that apply to the product's sector, audience and jurisdictions before calibrating severity. The reason it gives is that what blocks a launch in one jurisdiction or sector may be routine in another. The team's own calibration is captured in `~/.claude/plugins/config/claude-for-legal/product-legal/CLAUDE.md`.